**Q: First time doing this. The EFS dialog wants my Google Cloud project again at the Terraform step. Same number as before? And what do I run afterward?**

This step takes the project's ID, whereas the earlier step took the project's number. In the Claude Console's **Connect storage** dialog for Enterprise Frontier Safeguards (EFS, in beta) on Google Cloud, select **Terraform**, enter the ID, and download `customer-bucket-setup-gcs.tf`. Save it to an empty folder.

You run the setup commands from inside that folder. The dialog displays the two `terraform` commands with your own values already filled in, so copy them from there. Check your organization's policies before applying: if domain-restricted sharing is on and the required accounts aren't allowed, the apply stops with an error.